**Q: I'm about to clone Zoom's chatbot-nodejs-quickstart. How is the project laid out, and where do the auth and webhook pieces live?**

The Zoom Team Chat quickstart is an Express app whose entry file is `server.js`. The Zoom plugin for Claude shows this structure in its samples reference:

```
chatbot-nodejs-quickstart/
├── routes/
│   ├── zoom-webhookHandler.js
│   └── oauth-routes.js
├── utils/
│   ├── zoom-api.js
│   ├── zoom-chatbot-auth.js
│   └── validation.js
├── views/
├── server.js
└── .env.example
```

In `routes/`, `zoom-webhookHandler.js` handles webhook events and `oauth-routes.js` handles the OAuth flow. In `utils/`, `zoom-api.js` holds API helper functions, `zoom-chatbot-auth.js` generates tokens, and `validation.js` verifies webhook signatures. The `views/` folder contains EJS templates, and `.env.example` lists the environment variables.